Before routing a PHP app's Claude traffic to Amazon Bedrock's Messages-API endpoint, check the model. Claude Opus 5.5 can be requested as `'anthropic.claude-opus-5-5'`, since IDs on Bedrock begin with `anthropic.`. Claude Opus 5.6, Claude Sonnet 5.6, Claude Fable 5.2 and Claude Mythos 5.2 cannot be reached with the Anthropic PHP SDK's client for that endpoint. That client receives the AWS region through `awsRegion:` and is named `Anthropic\Bedrock\MantleClient`.

```php
use Anthropic\Bedrock\MantleClient;

$client = new MantleClient(awsRegion: 'us-east-1');
```